**Decision guide: keep a new Claude Code default or switch it off?**

Four behaviors introduced in late June 2026 each have a matching control. Find the situation that describes you.

**You run `!` commands only to give Claude context.** Bash mode is entered with `!`. Claude Code 2.1.186 (June 22, 2026) changed it so that Claude responds to the command's output automatically. If you preferred the earlier context-only behavior, add this to settings.json:

```json
{ "respondToBashCommands": false }
```

Keep the default if you want a reply after each command. Live file path autocomplete was added to bash mode in 2.1.193 (June 25, 2026).

**You use fullscreen mode and want the mouse only for scrolling.** Version 2.1.187 (June 23, 2026) added mouse click support to select menus such as permission prompts, `/model` and `/config`. Version 2.1.195 (June 26, 2026) then added `CLAUDE_CODE_DISABLE_MOUSE_CLICKS`, which turns off click, drag and hover in fullscreen mode while wheel scroll keeps working.

**You leave background shell commands idle and need them to stay up.** Automatic memory-pressure reaping of idle background shell commands arrived in 2.1.193. Setting `CLAUDE_CODE_DISABLE_BG_SHELL_PRESSURE_REAP=1` disables it.

**You export OpenTelemetry logs with prompt content.** The `claude_code.assistant_response` log event, also from 2.1.193, carries the model's response text. It is redacted unless `OTEL_LOG_ASSISTANT_RESPONSES=1`, with one exception: when that variable is unset, it follows `OTEL_LOG_USER_PROMPTS`. Deployments already logging prompts therefore began receiving responses after upgrading. Choose `OTEL_LOG_ASSISTANT_RESPONSES=0` for prompts only, or `1` to log responses deliberately.